System content, including a mid-conversation system message appended to `messages` in the Claude Messages API, is read by Claude as operator instructions and followed, on every model that supports the feature (Claude Opus 5.5 and Claude Haiku 5.5 among them). Text from outside the conversation therefore does not belong there. Raw tool output, retrieved documents, and web content placed directly in a `role: "system"` entry would acquire operator-level authority. Such data stays in `tool_result` blocks, and the usual mitigations for jailbreaks and prompt injections still need to be applied.